Every outbound call in a hotel review-reply tool runs through a shared HTTP helper that serializes bodies as JSON. The developer assumes that an OAuth server accepts only form posts, so he labels the JSON as form data and considers moving the credentials into the URL.

Neither step suits Claude Platform OAuth, which is in beta. Credentials go in the request body, and `auth.claude.com` takes either JSON or `application/x-www-form-urlencoded`, with a `Content-Type` header set to match. The helper's JSON works once the header describes it correctly.

Two other locations are ruled out. Credentials in a URL query string are rejected. An HTTP Basic `Authorization` header isn't read for credentials, and the pushed authorization request (PAR) endpoint can refuse a request that carries one, so he confirms that the helper doesn't add it.